**Claude Code controls before and after 2.1.110 and 2.1.111**

Two consecutive releases of Claude Code, Anthropic's agentic coding tool, changed what several keys and commands do in the terminal interface.

| Control | Release | Behavior after the change | Note |
|---|---|---|---|
| `Ctrl+O` | 2.1.110 | Toggles between normal and verbose transcript only | Focus view moved to the new `/focus` command |
| `Ctrl+U` | 2.1.111 | Clears the entire input buffer | Previously deleted to the start of the line; `Ctrl+Y` restores |
| `Ctrl+L` | 2.1.111 | Forces a full screen redraw | Still clears the prompt input as well |
| `/effort` with no arguments | 2.1.111 | Opens an interactive slider | Arrow keys move between levels, Enter confirms |
| `t` in the `/skills` menu | 2.1.111 | Toggles sorting by estimated token count | New sorting option |

The `Ctrl+U` change widens what gets removed. The key used to stop at the start of the line, and after 2.1.111 it empties the whole buffer, with `Ctrl+Y` bringing the text back.

Display options grew in the same pair of releases. Version 2.1.110 introduced the `/tui` command and a matching `tui` setting. Running `/tui fullscreen` switches to flicker-free rendering while staying in the same conversation, and the `autoScrollEnabled` config can disable conversation auto-scroll in fullscreen mode. Version 2.1.111 added a theme called "Auto (match terminal)", picked from `/theme`, which follows the terminal's dark or light mode.